Before letting a new workload onto his cluster, an administrator named Rahul checks what permissions it asks for. This one includes a service that creates and deletes pods, so he wants the file that grants those rights.

The workload is the Kubernetes hosting example for the Claude Agent SDK from Anthropic's claude-cookbooks repository. Its `manifests/` directory has five files:

```
└── manifests/
    ├── namespace.yaml
    ├── redis.yaml
    ├── egress-proxy.yaml
    ├── gateway.yaml           # SA + RBAC + Deployment + Service
    └── network-policy.yaml
```

Rahul wants `gateway.yaml`. It defines the gateway's ServiceAccount, RBAC (role-based access control), Deployment and Service together. The gateway talks to the Kubernetes API to manage one agent pod per session. The other files cover the namespace, Redis (which stores the session-to-pod mapping), the egress proxy that forwards agent traffic to the Anthropic API, and the network policy that restricts agent pods' outbound traffic.